`zoom_installations` is the example database table in the Zoom plugin's Marketplace Publishing & ISV Guide (anthropics/knowledge-work-plugins). It stores per-customer OAuth tokens and settings for a multi-tenant Zoom Marketplace app. The `account_id` column is unique and indexed, `installed_at` defaults to `NOW()`, and `settings` is a JSONB column.

```sql
CREATE TABLE zoom_installations (
    id SERIAL PRIMARY KEY,
    account_id VARCHAR(255) UNIQUE NOT NULL,
    access_token TEXT NOT NULL,
    refresh_token TEXT NOT NULL,
    token_expires_at TIMESTAMP NOT NULL,
    installed_at TIMESTAMP DEFAULT NOW(),
    settings JSONB DEFAULT '{}'
);

CREATE INDEX idx_zoom_account ON zoom_installations(account_id);
```